**If I don't pull the output of my Claude batch job right away, how long will it stick around? I figured it was 24 hours.**

You have longer than that. The results of a Message Batch on the Claude API stay available for 29 days. The 24-hour figure is a different limit: it's the longest a batch can take to process.

The 29 days are counted from when you create the batch. The clock doesn't start when the batch finishes, so a batch that took most of a day to end has already used that much of its window. Fetch the results within that period; in the Python SDK, call `client.messages.batches.results()` with the batch's ID.